Rafael wrote a small gauge for how full his Claude Code conversation is. It adds token counts and divides by a window size he typed into the script by hand, and he doesn't trust the result.

That arithmetic is unnecessary. The Claude Code status line, the bottom bar that shows whatever his script prints, passes ready-made values in the JSON on stdin. `context_window.used_percentage` is the pre-calculated percentage of context used. `context_window.remaining_percentage` is `100` minus `used_percentage`. `context_window.context_window_size` is the maximum context window size in tokens, which replaces his hard-coded number.

```bash
#!/bin/bash
jq -r '.context_window |
  "\(.used_percentage // 0)% used, \(.remaining_percentage // 100)% left of \(.context_window_size) tokens"'
```

He could also have Claude Code generate the script by typing `/statusline show model name and context percentage with a progress bar`.